The Slide Structure template belongs to the competitive-analysis skill of the Market Researcher agent plugin in Anthropic's anthropics/financial-services repository. It divides a slide into three parts. At the top is a headline that states an insight rather than a topic, marked in the template as "[Insight headline, not topic]". The main content occupies the middle. A footer line closes the slide with a citation and its date:

```
Source: [Citation] ([Date])
```